**Is there a compare or diff option in Claude's token counting API, where I hand over draft A and draft B and get the delta?**

You compute the delta yourself. The Claude API's `count_tokens` endpoint (`POST /v1/messages/count_tokens`) is stateless, meaning it keeps nothing from one call to the next. Comparing two versions takes two separate calls: send draft A and note its `input_tokens`, send draft B and note its `input_tokens`, then subtract the first from the second. A positive result means draft B is larger, and a negative one means it's smaller.

Use the same model ID in both calls, the one you'll run inference on (for example `claude-opus-5-6`), because token counts are model-specific.